**Three things that happen to a tool during a long session**

A deployment agent running on Claude Fable 5.1 through the Claude API replays its `thinking` blocks on each request. The model's prefix check requires that what preceded each block, including the `tools` array, still matches what was originally sent. Ordinary events in a tool's life put that at risk.

**The user loses permission to deploy.** Deleting the tool from `tools` looks natural, but it is the break named `tool_set_changed` (kind `tools_changed`), which covers any tool added or removed after the first request. Keep the definition in the array and withdraw the tool with a `tool_removal` block. If the model still calls it, return an ordinary "not available" error. `tool_removal` travels with mid-conversation `role: "system"` messages, which some models, such as Claude Sonnet 5, do not accept.

**A provider disconnects, or a plugin or MCP server connects late.** These are other triggers for the same pattern. The baseline defense is to declare the full set when the conversation starts.

**The deploy tool's description goes stale.** Suppose it contains a version number, a date, a refreshed token or a live listing. Regenerating that text under the same name is `tool_schema_changed`, also of kind `tools_changed`, and the `prefix_diff.py` script shows it as `tools: X description changed at char N`. Freeze each description and schema for the conversation, then store and replay them exactly as sent.

When the text has to change, the route depends on a beta:

- Without `inline-tools-2026-09-15`, no append-only form expresses a same-name change. A new tool name is the only way to offer the changed text.
- With `inline-tools-2026-09-15`, append a `tool_addition` that carries the new definition.